Guardrail columns belong in the per-round table of a `/claude-api hillclimb` final report, each shown with its ratio to the baseline, meaning the Claude-powered app as measured before any change. They accompany the round, a one-line description of that round's change, the train score and the test score. Only deltas that clear noise are flagged. The others are suppressed or greyed out, so the user's attention goes to what actually moved.